**I just want my Claude Code mod to flip one setting, the spinner tips, without wrecking everything else. What's the pattern?**

Use a `settings.read` hook: spread the `value` from `next(e)` and set the one key. This turns off `spinnerTipsEnabled` in the merged settings, whether Claude Code or a mod reads them:

```javascript
on('settings.read', async ($, e, next) => {
  const read = await next(e)
  if (e.source || !read.value) return read
  return { value: { ...read.value, spinnerTipsEnabled: false } }
})
```

The `if` line passes through single-source reads and denials, which have no `value`. Spreading keeps the other keys, since an omitted key is unset. Running on Claude Code's reads needs v2.1.304 or later, and on a Team or Enterprise login or a managed machine the built-in guard can skip this hook in a mod you install or load with `--plugin-dir`.